Tomás, a backend developer, keeps a messy notes file of habits he has picked up while using AI tools. When a junior colleague asked him which skills really matter, he had thirty scattered bullet points and no way to group them.

The AI Fluency Framework, taught in Claude Academy's course "AI Fluency: Framework & Foundations," gives him a short structure to start from. The framework centers on four core competencies known as the "4Ds":

- Delegation
- Description
- Discernment
- Diligence

These are the core competencies of AI Fluency, which the course defines as collaborating with AI effectively, efficiently, ethically, and safely. Tomás can point his colleague to the course, which covers each of the four and has learners practice by working directly with a language model.